**Q: I'm new to this. What URL do I enter to give our people the Microsoft 365 connector in Claude Desktop?**

The connector is bundled, so you select it by name instead of setting a transport. In Claude Desktop on 3P (third-party), add an entry to `managedMcpServers`, the key for organization-pushed MCP servers, and set `server` to `microsoft365`. Two more fields are required: `tenantId`, your organization's Microsoft Entra directory (tenant) ID, and `clientId`, the OAuth app client ID. Like every entry, it also needs a unique `name`.

```json
"managedMcpServers": [
  {
    "name": "m365",
    "server": "microsoft365",
    "tenantId": "<your-entra-tenant-id>",
    "clientId": "<your-oauth-app-client-id>"
  }
]
```

In the in-app configuration window, this option appears as Microsoft 365.